Rate limits on the Message Batches API are its own. The API restricts the HTTP requests made to it, and it additionally restricts how many requests can be waiting for processing. Neither count touches the Messages API, Claude's synchronous endpoint: batch usage does not affect Messages API rate limits.